**Q: Is it true that clinicians using Elation Health's Clinical Insights don't have to wait for the whole answer before they start reading?**

Yes. The Clinical Insights interface streams its responses, so clinicians can begin reading an answer while it is still being generated. The wait before that point also shrank: Anthropic's customer story reports that when Elation Health migrated Clinical Insights to Claude, the median time to start seeing insights dropped by 61%. The faster start and the streaming display together connect chart review more naturally to a live visit. Clinical Insights is the chart summary feature in Elation's primary care electronic health record, and it runs on Claude Haiku 4.5.